**Q: Our product is already in the Okta Integration Network. Surely that means Okta customers are all set for Claude's auto-connect?**

One more step is needed. Work with Okta to enable Cross App Access (XAA) for your Okta Integration Network app. If XAA isn't enabled, your customers need to create a custom Okta app for your product.

This applies to connectors that support Enterprise Managed Auth, which Claude calls auto-connect. The feature is available on Claude Team and Enterprise plans and lets an organization connect its users to your MCP server using signed identity assertions, which the customer's identity provider can issue, in place of per-user OAuth consent.